**Retention on the retrieve local session endpoint**

The Claude Compliance API endpoint `GET /v1/compliance/apps/sessions/local/{local_session_id}` enforces retention at the moment it serves the response. A local session, such as one run in Claude Code or Cowork, reflects only its retained inference calls. Once every inference call in the session has aged out of retention, the endpoint answers the request with a 404 instead of a session object.